List Plugin Marketplaces (`GET /v1/organizations/plugin_marketplaces` in the Claude API) answers a successful call with HTTP 200 and a JSON object that has two top-level fields. `data` is an array of plugin marketplace objects, ordered newest first. `next_page` is either a pagination token, a string used to fetch the following page, or null. The endpoint is part of the Plugins API, which is limited to Claude Enterprise organizations and is not offered to Claude Platform (Claude Console) organizations or to organizations with HIPAA readiness enabled.